# Questions and Answers on Zoom CRC Granular Scopes

These answers draw on the granular OAuth scopes reference in the Zoom plugin, which Anthropic's knowledge-work-plugins repository hosts. CRC stands for Conference Room Connector, and its scopes start with `crc`.

**Which scope gets an API Connector's private key?**
The endpoint is listed with `crc:read:apiconnector_private_key:admin` and `crc:read:apiconnector_private_key:master`. These are separate from the scopes for the connector itself.

**And which one updates that key?**
Updating it uses `crc:update:apiconnector_private_key`, ending in `:admin` or `:master`.

**What does an app need to change the Cisco/Polycom Room Account Setting?**
The update endpoint maps to `crc:update:rooms_account_settings:admin` or `crc:update:rooms_account_settings:master`.

**Is reading that setting a different scope?**
Yes. Getting it maps to `crc:read:rooms_account_settings:admin` or `crc:read:rooms_account_settings:master`.

**What covers the participant identifier code?**
The endpoint named "Get participant identifier code" is listed with two scopes, `crc:read:participant_identifier_code:admin` and `crc:read:participant_identifier_code:master`.

**Why do the update endpoints not use `write`?**
In the CRC tables, `write` goes with Create endpoints and `update` goes with Update endpoints. The other two actions are `read`, which serves Get and List endpoints, and `delete`, which serves Delete endpoints. The Contact Center address book scopes in the same reference match actions to endpoint types in the same way.